**Q: I assumed that in an industry as regulated as life sciences, most companies would feel they have AI risk and governance under control. Is that what the data shows?**

No, the survey data points the other way. In Deloitte's 2026 State of AI in the Life Sciences and Healthcare Industry report, just 28 percent of healthcare and life sciences companies felt ready to handle the risk and governance that come with agentic AI. That share is lower than the 34 percent who felt highly prepared to adopt agentic AI, and far below the 72 percent who planned to deploy it in the next two years. Anthropic quotes these Deloitte numbers in its Enterprise AI Transformation Guide for Life Sciences.